To confirm that a Claude Code hook script approves safe commands and blocks dangerous ones, feed it sample JSON through a pipe and compare `$?` with the expected code. For a validator called `validate-bash.sh`, the input `{"tool_input": {"command": "ls"}}` should produce exit code 0 (approve), while a dangerous command should produce 2 (block):

```bash
result=$(echo '{"tool_input": {"command": "rm -rf /"}}' | bash validate-bash.sh)
if [ $? -eq 2 ]; then
  echo "✓ Test 2 passed"
else
  echo "✗ Test 2 failed"
fi
```

Both cases make up `test-hook.sh`, the unit test shown in `references/advanced.md` of plugin-dev's hook-development skill.